**Lab exercise: adapting Helm commands to a renamed Claude Enterprise MCP tunnel install**

*Setup.* A Claude Enterprise MCP tunnel has a Helm install of the tunnel stack named `tunnel-east`, using the setup token certificate option.

*Task 1: adapt the expiry command.* The standard Helm maintenance commands assume `values.yaml` and the name `mcp-tunnel`:

```bash
kubectl -n mcp-tunnel get secret mcp-tunnel -o jsonpath='{.data.tls\.crt}' | base64 -d |
  openssl x509 -noout -enddate
```

An install with another install name puts that name in place of `mcp-tunnel` in every step and command:

```bash
kubectl -n tunnel-east get secret tunnel-east -o jsonpath='{.data.tls\.crt}' | base64 -d |
  openssl x509 -noout -enddate
```

*Task 2: choose an alert.* On a default install, the `mcp-tunnel-cert-renew` CronJob runs server certificate renewal, and its failed Jobs are what to alert on. Apply the same name substitution here.

*Task 3: interpret the output.* A date 12 days out is a fault, because working renewal holds the date at about 30 days or more; treat it as a certificate that didn't renew. A date 55 days out is inconclusive. Schedule another reading for when that date is under 30 days away. If the tunnel has more installs, each gets its own check.

*Task 4: plan a change.* Deploying a new route or setting means applying a change to the install. If this Helm install must run at the tunnel client limit, change its rollout strategy.

*Extension.* A team deploying with Argo CD follows the Helm instructions wherever Argo CD has none of its own. The same rule covers `kubectl apply`, including Kustomize, although those installs use their own server certificate and skip the renewal check.